Marta maintains a recording bot for an architecture firm whose client reviews benefit from a sharp picture. She wants the best quality available without hard-coding one setting that a different SDK version might reject.

For this, the Zoom plugin's "High-Level Scenarios for Meeting SDK Linux" guide, from a partner-built plugin in anthropics/knowledge-work-plugins, offers flexible resolution selection that adapts to the SDK version. It tries the highest resolution first and falls back gracefully:

```cpp
ZoomSDKResolution resolutions[] = {
    ZoomSDKResolution_1080P,
    ZoomSDKResolution_720P,
    ZoomSDKResolution_360P
};

for (auto res : resolutions) {
    SDKError err = video_renderer->setRawDataResolution(res);
    if (err == SDKERR_SUCCESS) {
        std::cout << "Using resolution: " << res << std::endl;
        break;
    }
}
```

`video_renderer` is the bot's `IZoomSDKRenderer*`. Because the list runs from 1080p through 720p to 360p and the loop stops at the first `SDKERR_SUCCESS`, Marta's bot keeps the highest setting that the call accepts.